Checking which apps or websites an iPhone has, switching its mode, adjusting its Apple settings and finding it after it goes missing are all requests that a user can put to Claude. They become available through Tinyphone, a Claude marketplace plugin for limiting the apps on a kid's or a parent's iPhone, whose listing says the viewing and changing apply to any phone. The plugin requires Tinyphone for Mac on macOS 27.